The fields `display_title` and `latest_version` of an Agent Skill both get new names once a Claude Skills API request drops the `skills-2025-10-02` beta header. `display_title`, limited to 64 characters and unique per workspace, turns into `display_name`, which allows up to 255 characters, need not be unique, and is derived from the `name` in `SKILL.md` when omitted. `latest_version`, an epoch-microsecond string such as `"1759178010641129"`, turns into `latest_version_id`, which holds a version ID such as `"skver_01AbCdEfGhIjKlMnOpQrStUv"`.